**Q: Windows installer for Claude Code says `Failed to get manifest`. What does that even refer to, and where's the real error?**

It's one of three related messages from the Claude Code Windows install script. Each names the item the script was fetching from `downloads.claude.ai` when it stopped: `Failed to get latest version` for the version number, `Failed to get manifest` for the manifest, and `Failed to download binary` for the binary. None of them is the root cause by itself, and where the specific error appears depends on your shell. In PowerShell, read what follows the first colon in the message. In CMD, look above the message at the `curl` line that was printed there. That underlying error tells you which fix to apply.